**Porting a Python-style agent design to Rails: which Anthropic pieces exist?**

*I sketched our assistant around the Agent SDK, then remembered the backend is Rails. Before I rewrite the diagram, what can a Ruby process actually call?*

Take the Agent SDK off the diagram, because it is not yet available for Ruby. What your Rails code can use is the Anthropic Ruby SDK, which supports the Claude API. Ordinary requests go through `client.messages.create`, where `client` is an `Anthropic::Client`.

For work involving tools, the Ruby SDK has a tool runner, reached as `client.beta.messages.tool_runner()`. The tool runner is in beta, which is why it sits under `client.beta`, so mark it that way in your design. In short, Ruby has the Claude API client and a beta tool runner, and no Agent SDK yet.